**I'm new to supporting our Zoom web embed, and someone just wrote in saying "Joining meeting timeout" with no other detail. What should I ask them before I start digging?**

The Zoom plugin for Claude suggests five quick questions in its Meeting SDK web reference on join timeouts and browser restrictions. Find out the browser and operating system. Ask whether the person is behind a corporate proxy, VPN or firewall. Check whether the issue reproduces on a clean network, such as a mobile hotspot. Ask whether any ad blockers or privacy tools are enabled. Finally, establish which web view the app uses: Client View (CDN, `ZoomMtg`) or Component View (npm, `ZoomMtgEmbedded`). The same questions apply to the message "Your organization has disabled access to Zoom from the browser".